An analyst at a seed fund is assembling a list of young agent companies and wants to know how quickly one of them began earning money after going public with its product. For Tasklet, a business automation startup built on the Claude Platform, Anthropic's customer case study supplies two figures. It reports that with Claude, Tasklet achieved 160% month-over-month revenue growth, and that the company reached over $2.5M ARR (annual recurring revenue) within five months of launch. The analyst should record both numbers as claims from that case study and tie them to the period they describe. Tasklet launched publicly by October 2025, and the 160% growth rate is given as the pace five months in.